Three separate symptoms show up in long-running agents on the Claude API, each with its own remedy. Stale turns cluttering the current session are pruned by context editing. A session closing in on the context window limit is summarized by compaction. State that must still exist in a later session is kept by memory. An agent can face all of these needs at once, and it is common for long-running agents to run the three patterns together.